A recruiting product that reads PDF résumés is moving from the Claude API to Amazon Bedrock. Its current code uploads each résumé once and afterwards passes only a reference to the stored file. The developer asks whether this design survives the move.

It needs one change. On Amazon Bedrock, PDF support is available for all models through both the Messages API and Managed Agents, but only with base64 sources. A base64 source carries the encoded file in the request itself, so it replaces the `file_id` reference. For the Messages API, the Python code builds the block this way:

```python
import base64

with open("resume.pdf", "rb") as f:
    pdf_data = base64.standard_b64encode(f.read()).decode("utf-8")

document_block = {
    "type": "document",
    "source": {
        "type": "base64",
        "media_type": "application/pdf",
        "data": pdf_data,
    },
}
```

The same base64-only condition holds if the team uses Managed Agents on Amazon Bedrock.